**Capping Claude Tag spending in a private Slack channel**

A private Slack channel can have its own Claude Tag spend limit, as can any other channel. All that is needed to identify it is the Slack link or the channel ID. In admin settings, open Claude Tag's spend limits page and use the Add channel button, which was added in the Claude Code 2.1.286 release on September 30, 2026.